Response files for Safety Cases in Enterprise Frontier Safeguards (beta) have storage and encoding rules in addition to their field rules. A response file, which reports your team's findings to Anthropic, must be plain JSON no larger than 256 kB. It can't begin with a byte order mark or contain the same key twice, and it has to use your bucket's default encryption. Windows PowerShell 5.1 adds a byte order mark. A file saved that way is invalid, and Anthropic treats it as no response.